**Using AWS credentials instead of an Anthropic API key**

When a Claude Managed Agents session is created on Claude Platform on AWS, the caller proves its identity with an AWS access key ID and secret access key, and the bearer header holding `$ANTHROPIC_API_KEY` is dropped. In curl the key pair is passed as `--user "$AWS_ACCESS_KEY_ID:$AWS_SECRET_ACCESS_KEY"`, and `--aws-sigv4 "aws:amz:$AWS_REGION:aws-external-anthropic"` tells curl to sign the POST to `/v1/sessions` with it. This method of authenticating the beta Create Session request is AWS SigV4 signing.